**Honestly I can't think of anything in my Claude app that an eval tuning loop shouldn't touch. What do people normally put on the off-limits list?**

Three items are typical: a compliance disclaimer, a tone requirement, and a tool that is contractually required. Read through your prompt and tool definitions with those in mind and see whether any apply.

The `/claude-api hillclimb` workflow asks for this list even when you give it an open scope such as "whatever moves it". An open scope is a fine answer, but there is almost always something that has to stay as it is. Whatever you list becomes a hard constraint, left alone in every round even if changing it looks likely to improve the target metric.